A general counsel (GC) should verify the language of the playbook's work-product header before a team switches on the step that prepends it. This advice comes from the adaptation notes in the README for the Renewal Watcher template in anthropics/claude-for-legal, which lists it among the checks to make before trusting the output. The instruction to prepend that header sits in the headless append in `agent.yaml`.